**Handover notes: the GitHub Actions job that calls the Claude API**

Welcome to the build team. You now own the workflow that asks Claude Opus 4.6 to summarize merged pull requests. Three items are open, and one reference will help with them.

**1. Replace the static API key.** The job holds a long-lived key today. Workload Identity Federation, which launched on May 4, 2026, let workloads authenticate to the Claude API with short-lived OIDC tokens from their own identity provider. GitHub Actions was among the named providers, along with AWS IAM, Google Cloud, Kubernetes, Microsoft Entra ID, Okta, and SPIFFE. Your part is to configure the issuer and federation rules in the Claude Console. Token exchange and refresh are handled automatically by the SDK.

**2. Plan the model upgrade as its own change.** We want Claude Opus 4.7, released on April 16, 2026. It came with API breaking changes versus Claude Opus 4.6 and an updated tokenizer, so editing the model name is not the whole job. Go through the migration guides before you upgrade.

**3. Find out our limits before adding parallel jobs.** The Rate Limits API was released on April 24, 2026, for administrators. It lets them query by program the rate limits configured for the organization and for its workspaces. Ask an administrator for the values of our workspace.

**Reference while you code.** The Claude API skill was released on April 29, 2026, as an open-source Agent Skill. It gives Claude up-to-date reference material for building on the Messages API and Claude Managed Agents in eight languages. It shipped bundled with Claude Code, and a copy lives under `skills/claude-api` in the `anthropics/skills` repository on GitHub.